Last year a data analyst called Hiro saved a handful of reusable prompts for Claude Code as files in his repository's `.claude/commands/` folder, including one for cleaning survey exports. Colleagues now talk only about skills, and he is setting aside an afternoon to migrate everything before his files stop working.

The migration is not required. "Custom commands" is the older Claude Code name for what are now called skills, and files in `.claude/commands/` still work. His survey-cleaning file can stay where it is.

What changes for Hiro is vocabulary. When he wants to learn how to extend his collection, "skills" is the word to search for in the Claude Code docs. When he meets "custom commands" in an older blog post or community thread, he can read it as the earlier name for skills.